**ToolUse and ToolResult blocks (Claude API)**

ToolUse and ToolResult blocks are the two kinds of message content that carry multi-turn tool use between Claude and a developer's server. A ToolUse block comes from Claude and asks for a particular tool to be run, for example `get_current_datetime`. A ToolResult block goes the other way: the server calls the requested function and sends the output back to Claude in this block. Claude makes the request, while the developer's server executes the function.